When a call to `GET /v1/organizations/connector_requests/{directory_connector_id}/requesters` fails with HTTP 400, a client can read `error.details.error_code` in the response body to look for a specific code. Beyond the Claude API's general HTTP errors, the code that List Connector Request Requesters can put in that field is `too_many_connector_requests`. The endpoint is in the beta Connectors API, which serves Claude Enterprise organizations and not Claude Platform (Claude Console) organizations or those with HIPAA readiness enabled.